**Enforce verdicts** asks for confirmation when you turn it on in Inference hooks (Claude Enterprise), and the dialog box restates your failure handling choice. On a newly saved endpoint that choice is **Allow the request**. Once confirmed, Claude is gated on your AI security server's verdict for each check you turned on. To evaluate verdicts on live traffic without blocking anyone at first, set **Mode** to **Shadow mode** beforehand. Switching **Enforce verdicts** off stops all checks and keeps your configuration.